A game studio's build engineer, Mateo, hands long refactoring jobs to Claude Code background sessions. His credentials are configured and valid, yet some jobs die with `Could not resolve authentication method`. He has been restarting them by hand. The machine runs v2.1.170.

An upgrade is the right move. Before Claude Code v2.1.174, a background session assigned to an idle pre-initialized worker could fail with this error even when valid credentials were configured. Cloud sessions had a similar failure for slightly longer: before v2.1.176, a cloud session that sat idle before being claimed could hit it too. Mateo should upgrade to v2.1.176 or later, the version that covers both the background and the cloud case. This advice applies when the credentials are already configured; the message otherwise means the session had no credential at all when it reached the API client.